**I went looking for an auth field when adding GitHub MCP to my Claude Managed Agents agent definition. Does the credential belong in `agents.create`?**

No. At agent creation you declare the GitHub MCP server without auth: an `mcp_servers` entry plus an `mcp_toolset` that names it. The OAuth credential arrives later, in a vault attached at session creation through `vault_ids`. This TypeScript SDK example (beta namespace, model `claude-opus-5-6`) also enables the agent toolset with `web_fetch` and `web_search` turned off:

```ts
const agent = await client.beta.agents.create({
  name: 'GitHub Agent',
  model: 'claude-opus-5-6',
  mcp_servers: [
    { type: 'url', name: 'github', url: 'https://api.githubcopilot.com/mcp/' },
  ],
  tools: [
    {
      type: 'agent_toolset_20260401',
      default_config: { enabled: true, permission_policy: { type: 'auto' } },
      configs: [
        { name: 'web_fetch', enabled: false },
        { name: 'web_search', enabled: false },
      ],
    },
    { type: 'mcp_toolset', mcp_server_name: 'github' },
  ],
});
```

The `mcp_server_name` value, `github`, matches the server's `name`.